To keep its saved chat logs tidy, a project-management bot strips everything except text from Claude's replies before sending the history back. Its developer has just started attaching a task-tracker server mid-chat and wonders whether that trimming still makes sense.

It should stop. After an MCP connector server is added mid-conversation on the Claude Messages API (beta), the response includes an `mcp_tool_listing` block, which records the tools the API fetched from that server. The next request should return the assistant message unchanged and keep both beta headers: `inline-tools-2026-09-15` and the chosen `mcp-client` header, either `mcp-client-2026-09-15` or `mcp-client-2026-11-21`. With the listing present in the history, the API relies on it and does not query the server for its tools again.

A developer who prefers to decide the list directly has another option: pinning the MCP server's tool list.